Hooks that come from a Claude Code plugin can go wrong in three visible ways. They can fail to load, in which case the **Errors** tab of the `/plugin` panel shows a load failure for them. They can load and then produce `<hook name> hook failed` notices or a blocking error in the session transcript. A hook can also load with no error at all and simply never fire.